**If Claude never learns my display size, what do its coordinates refer to?**

*Looking at `computer_toolset_20260801`, I see nowhere to put width, height, display number or even a tool name. That seems like too little information to click anything accurately.*

The screenshots supply the frame of reference. With the Claude API's computer use toolset, coordinates are always expressed in the pixel space of the screenshots your application returns, so `display_width_px`, `display_height_px` and `display_number` aren't accepted. If you shrink screenshots before sending them, scale the coordinates back up before acting on the real display.

`name` is absent for a different reason: the toolset version fixes the names of its member tools, such as `screenshot` and `left_click`. Sending `name` or any of the three display parameters produces an `invalid_request_error`.